`GetOwner()` on the illustrative `AnimalUnionParam` stands for the kind of method that request unions have in the Anthropic Go SDK. A request union is a struct with `Of`-prefixed variant fields, only one of them non-zero. Its methods reach the subproperties and return a pointer to the value, if present. Calls can be chained, and the pointer allows mutation once it has been checked against `nil`.

```go
if address := animal.GetOwner().GetAddress(); address != nil {
	address.ZipCode = 94304
}
```